**Q: Product won't let us change how we compact. Recent turns stay verbatim after the summary. Can that design survive preserved thinking?**

It can, at the price of the reasoning in the retained turns. On Claude models with preserved thinking, such as Claude Fable 5.1, keep-tail and background compaction invalidate those turns' `thinking` blocks because the history before them changed. You have two ways to keep the scheme. Strip the thinking from the retained turns yourself, as a deterministic, recorded strip, or send `drop_block` so the API drops the failing blocks. Both lose the same reasoning. The strip is explicit, while `drop_block` is one field. That field also enforces the check on every request carrying it, so fix your other history edits before putting it in production code.